Every request from a craft brewery's batch-tracking app carries the same long block of pasted instructions explaining how the head brewer evaluates fermentation logs. The developer looked at Anthropic's ready-made options in the Claude API and found PowerPoint, Excel, Word and PDF. None of them covers this brewery's methods.

Those four are the pre-built Agent Skills (`pptx`, `xlsx`, `docx` and `pdf`), and they are not the only kind available. A Skill extends Claude with specialized expertise, and developers can create custom Skills that hold domain-specific expertise of their own. The head brewer's evaluation method is knowledge of that kind.

For worked examples of building a custom Skill, the developer can open the Agent Skills Cookbook at https://platform.claude.com/cookbook/skills-notebooks-01-skills-introduction.